**Q: I'm getting a new laptop. My Claude chats will just be there when I log in, like they were on claude.ai?**

Not in Claude Desktop on 3P, the setup where the desktop app uses your organization's third-party cloud provider. History there is stored on the device and doesn't follow you to another computer, so talk to IT before you change devices.

Except for SSH remote sessions and any export or copy that was made, your history exists only on that one device. This also means deleted history can't be recovered.